`anthropic::CallError` is the error type that a failed call returns in the Anthropic Rust SDK, the public beta `anthropic` crate for the Claude API. Its `CallError::Api` variant holds an error that the API returned, and `e.status()` reads that error's status. Failures of any other kind can be handled by a final `Err(e)` arm, which in this example prints the error.

```rust
use anthropic::CallError;

match client.messages().create(params).await {
    Ok(message) => println!("{}", message.text()),
    Err(CallError::Api(e)) => eprintln!("the API returned status {}", e.status()),
    Err(e) => eprintln!("{e}"),
}
```